Noor's dashboard shows who sent each outside message to a remote session. Some entries with withheld content still show full attribution, others show only a type, and a few show nothing. She has opened a bug against her own code.

The pattern matches how the Compliance API's "Retrieve remote session messages" endpoint (`GET /v1/compliance/apps/sessions/remote/{claude_remote_session_id}/messages`) fills `delivery`, the attribution on messages a session received outside its own turns. It depends on why the content is missing:

- Content withheld for size: the message keeps its `delivery`.
- Unreadable content on a `poll_event`: `delivery` is null.
- Unreadable content on other types: `delivery` carries only `type`, with every other field null. Messages stored before 2026-08-17 UTC may have `delivery` null instead.

Noor's code should handle all three shapes, and should not take a null `delivery` as proof that a message came from the session's own turns.